**Controlling a deployment versus reading its runs**

Pausing a Claude Managed Agents (beta) deployment, unpausing it or running it are actions on the deployment itself, as are creating, updating and archiving it. All six go through `client.beta.deployments` in the Python and TypeScript SDKs. Looking at the runs is a read operation on another resource, which can list runs or retrieve one. That resource is named `deployment_runs` in Python and `deploymentRuns` in TypeScript.

```
client.beta.deployments.pause
client.beta.deployments.unpause
client.beta.deployments.run
client.beta.deployment_runs.list    # Python
client.beta.deploymentRuns.list     # TypeScript
```